**How to install and try the Prior Authorization Review Skill**

The Prior Authorization Review Skill, which helps payers review prior authorization requests, ships inside Anthropic's Claude for Healthcare plugin. The plugin is experimental and is provided as-is for evaluation against test or sandbox systems. It is not validated for clinical use, it is not a medical device, and it should not drive patient-care or coverage decisions without qualified human review.

1. Add the marketplace, then install the plugin in Claude Code:

```
/plugin marketplace add anthropics/healthcare
/plugin install healthcare@healthcare
```

The skill's `SKILL.md` file holds its complete installation and usage instructions.

2. Use the sample case files in `assets/sample/`. With these files the skill runs in demo mode and demonstrates the complete workflow on a pre-configured lung biopsy case. Demo mode skips the NPI MCP lookup (the provider credential check) for the sample provider only. The other MCP (Model Context Protocol) calls, to the ICD-10 and CMS Coverage connectors, execute normally.

3. Examine the result of Subskill 1, Intake & Assessment. It writes its consolidated assessment and recommendation to `waypoints/assessment.json`. At this stage the professional reviews the AI recommendation and the supporting evidence before moving to the decision phase.

4. Check the two files that Subskill 2, Decision & Notification, produces. The final decision record is `waypoints/decision.json`, and the notification for the provider is `outputs/notification_letter.txt`.